"I'm an owner, I'll make it for you," says a manager at a dental-supply distributor when a developer asks for a credential. The developer's tool lists the members of the company's Claude Enterprise organization. Whether the manager can deliver depends on which kind of owner he is.

The credential is an Enterprise Admin API key, and creating one takes either the primary owner role or the organization owner role. The two roles differ in which scopes, the permissions placed on a key, they can select:

- **Primary owner:** any scope.
- **Organization owner:** Compliance API scopes only, and only on a key for their own organization.

The manager turns out to be an organization owner. He could create a key with Compliance API scopes for this organization, but any scope outside that group is closed to him. The developer sends the request to the primary owner.